**Troubleshooting: a Claude token count is not what you expected**

These entries cover the Claude API's token counting endpoint, `/v1/messages/count_tokens`, which estimates a request's input tokens before the message is created.

*Symptom: old thinking blocks are in the request but seem to add nothing.* Check how the model treats history. On models that keep only the last turn, the API strips thinking blocks belonging to previous assistant turns, so they are absent from the count. On models that keep all prior turns, the same blocks raise `input_tokens`.

*Symptom: thinking raises the count even on a model that keeps only the last turn.* Look at which turn the thinking belongs to. Stripping concerns previous assistant turns. Thinking in the current assistant turn does count as input.

*Symptom: the count jumped after a switch to Claude Fable 5.2 from a model older than Claude Opus 4.7.* This is the expected result of a tokenizer change. Claude Fable 5, 5.1 and 5.2 and Claude Mythos 5, 5.1 and 5.2 count a prompt at roughly 30 percent more tokens than models before Claude Opus 4.7, and the precise increase varies with content. Usage and billing on those six models follow the newer counts.

*Symptom: `cache_control` blocks seem to trigger no caching.* Prompt caching, which reuses prompt prefixes to cut cost and latency on repeated prompts, happens only when a message is actually created. The counting endpoint accepts `cache_control` blocks but produces its estimate without any caching logic.

*Symptom: counting a PDF returns `invalid_request_error`.* Inspect the `source` of the `document` block. The endpoint rejects `url` and `file` sources. Send the PDF as base64 data, and make sure that it meets the PDF requirements that the Messages API applies.